**Q: I turned on `permissions.blockReadsOutsideWorkingDirectories`, and I assumed it only mattered for outside paths. Now Claude Code prompts on a command that touches nothing but my repo. What gives?**

The setting (Claude Code v2.1.257 or later) also affects commands that the shell parser can't trace. Examples are a command that changes directory more than once or one that runs a subshell. While the setting is on, such a command triggers a permission prompt the same way an outside read does, even if it names only paths inside your working directories.

This prompt doesn't apply when the command runs in the sandbox and the sandbox enforces the block. In auto mode, the classifier model can review untraceable commands instead of prompting you, depending on your connection and on server-side review.